The "I don't know" strategy gives Claude explicit permission to admit uncertainty, a step that can drastically reduce false information. In a prompt asking for analysis of an acquisition report, the permission can follow the list of topics:

```text
Focus on financial projections, integration risks, and regulatory hurdles. If you're unsure about any aspect or if the report lacks necessary information, say "I don't have enough information to confidently assess this."
```

The instruction names two triggers, doubt about an aspect and a gap in the report. It is a basic defense against hallucinations, meaning incorrect or context-inconsistent text, and critical information should still be validated.